A `policyHelper` in Claude Code's managed settings lost two sources of environment variables in version 2.1.323 (November 12, 2026). It was changed to no longer take them from user settings files or from files passed with `--settings`. Whatever the helper needs has to be set in the managed `env` or in the shell that launches Claude Code.